**The `x-cc-gateway-version` header and gateway issue reports**

`x-cc-gateway-version` is a response header on `/managed/settings` that shows the version of Claude apps gateway. The landing page at `/` shows the version too. A report about a gateway issue should include this version, the gateway's stderr for the relevant window, `gateway.yaml` with secrets redacted, and what changed recently. The stderr includes the audit event stream, and the audit log records developer identities, so review and redact it before posting to a public issue.